Before overriding a default, it helps to know what the default is. The `ant` CLI for the Claude API attaches a beta header by itself to commands under the `beta:` prefix, and `--beta <header>` replaces it, for example to opt into a different schema version. For listing agents, the automatically added line is:

```text
Anthropic-Beta: managed-agents-2026-04-01
```

It shows up in the HTTP trace of `ant --debug beta:agents list`. Running other `beta:` commands with `--debug` confirms their header the same way.